A trainee preparing his first quarterly document notices that the returns look better before the firm's charges are subtracted. He also wonders whether the fine print at the back can be dropped for a long-standing client.

Anthropic's client-report skill, in the anthropics/financial-services repository, addresses both points in its important notes. On returns it says: "Performance must be calculated net of fees unless client/compliance requires gross". Net of fees means after fees are deducted, and gross means before. The trainee therefore shows net figures, and the only exception is a requirement for gross from the client or from compliance.

On the fine print there is no exception. The skill says to always include appropriate disclaimers and disclosures, naming past performance and risk factors. Its report structure reserves the final page, part nine, for disclosures and disclaimers.